A chess-coaching app written by Grace carries Claude's reasoning from every past move in its history. Reasoning about move three is of little use at move forty, and she has been stripping it with her own code.

The beta Messages API does this through the `clear_thinking_20251015` edit in `context_management`. It keeps thinking blocks for the most recent assistant turns and removes them from older turns. The `keep` setting says how many turns qualify:

```json
"context_management": {
  "edits": [{
    "type": "clear_thinking_20251015",
    "keep": {"type": "thinking_turns", "value": 2}
  }]
}
```

Here the two latest assistant turns retain their thinking blocks. For a full game review, Grace can set `"keep": "all"` instead of a number of turns. `context_management` cannot be used in a request that sets `compaction`.